Marek is debugging an MCP server for a recipe app and needs to issue dozens of small requests in a row. He keeps repeating one-off commands like this one, which lists the tools and exits:

```bash
npx @modelcontextprotocol/inspector --cli node path/to/server/index.js --method tools/list
```

Spelling out the server every time has grown tiresome, and he would prefer to link up once and keep working.

That pattern belongs to `mcpdo`, a connection client installed by the MCP Inspector package, `@modelcontextprotocol/inspector`. With `mcpdo`, a developer connects to an MCP server a single time and then runs many commands against a named connection, which stays open between them. It is built on the same core as the Inspector's web, CLI and TUI clients. Marek should bear in mind that `mcpdo` is experimental, and that its daemon is one of the areas in the Inspector's security threat model.